**`console.error` in a stdio MCP server**

`console.error` is the logging call for a Model Context Protocol (MCP) server that runs over stdio, meaning standard input and output. It writes to stderr, which matters because stdout carries the protocol itself. The SDK v2 guide in Anthropic's mcp-builder skill ends its minimal TypeScript server with a startup message logged this way:

```typescript
serveStdio(createServer);
console.error("example-mcp-server running on stdio"); // stderr: stdout carries the protocol
```